# The Claude LTI for Canvas: An Overview

The Claude LTI is an LTI 1.3 integration that links Claude for Education with Canvas, the learning management system (LMS) made by Instructure. Two groups of people are the intended audience for its setup: administrators of a Claude for Education organization and LMS administrators. The work takes place in two systems, Canvas and Claude for Education, and it falls into three stages that happen in a set order.

**Stage one: the developer key.** An administrator creates a Claude LTI Developer Key inside Canvas. This key holds the addresses and settings for the integration, and saving it produces a Client ID.

**Stage two: the app.** Still in Canvas, the administrator installs the Claude LTI as an app, using the Client ID from stage one to identify it.

**Stage three: the connector.** The last stage moves to Claude. Someone signed in to Claude for Education as an administrator opens Organization settings > Connectors, at https://claude.ai/admin-settings/connectors, locates Canvas in the list and clicks "Enable." The details entered there come from what was created in Canvas during the first two stages.

The sequence follows from what each stage needs. The app install asks for an identifier that the developer key generates, and the Claude connector asks for identifiers found on the key and on the installed app.

Anyone with questions about a Claude for Education plan account or about the Claude LTI is encouraged to get in touch with their university's administrator or administrators.